**Design note: access and configuration for two services on Claude in Microsoft Foundry**

Two internal services will use the same Claude model through Microsoft Foundry. One is written in Python and the other in C#.

**Layout.** We create one Foundry resource, the container for security and billing configuration, and then two deployments inside it. Foundry allows several differently named deployments of one model, which lets us manage configuration or rate limits separately per service.

**Credentials.** Foundry supports API keys and Microsoft Entra ID tokens. Both use endpoints shaped like `https://{resource}.services.ai.azure.com/anthropic/v1/*`, where `{resource}` is our resource name. We start with API keys. If we adopt a Claude Mythos model, those calls should use Entra ID tokens.

**Sending the key.** Direct HTTP requests carry it in the `api-key` header or the `x-api-key` header; either works. SDK code hands the key to the Foundry client instead. Keys stay out of version control and public channels, because anyone holding one can call Claude through our resource.

**Environment.** With API key authentication, the Anthropic SDK's Foundry client needs a key and either a resource name or a base URL, and it picks up these variables automatically when defined:

- `ANTHROPIC_FOUNDRY_API_KEY`: the key.
- `ANTHROPIC_FOUNDRY_RESOURCE`: the resource name, such as `example-resource`.
- `ANTHROPIC_FOUNDRY_BASE_URL`: the full base URL, such as `https://example-resource.services.ai.azure.com/anthropic/`.

The base URL variable is an alternative in every SDK except C#, so both services set `ANTHROPIC_FOUNDRY_RESOURCE`.

**Network.** Should we want to limit network access, the resource can be added to a private network (Azure Virtual Network).